**What signing a Claude Enterprise member out everywhere does**

Signing a member out everywhere is a beta Admin API operation for Claude Enterprise (claude.ai) organizations, sent as `POST /v1/organizations/users/{user_id}/sign_out`. It ends the member's sign-in sessions, trusted devices, and OAuth tokens for your organization. It is not a lockout, because the member can sign in again right away. Keeping someone out takes a different step: remove them from the organization or, if the organization requires single sign-on, disable their account in the identity provider.